A startup founder notices that after his agent was blocked from a website, the sandbox software wrote up a suggested rule allowing that very site. He worries it has already opened the door, or that he is supposed to accept it.

Neither is so. NVIDIA OpenShell drafts rules from blocked connections, and this command lists them for one sandbox:

```sh
openshell rule get "$sandbox" --status pending
```

In the OpenShell sandbox quickstart for Claude Managed Agents (anthropics/claude-quickstarts), the test session produces one drafted rule, for `example.com`. Nothing in the list applies until a person approves it.

The quickstart's `openshell-sandbox` setup skill says to read the list as a summary of what was blocked. It also says not to approve a drafted rule to make the demo pass, and to leave the approval mode on manual on the gateway, the local service that creates sandboxes. The block on `example.com` is an expected result.